Signing in through a browser after connecting to the hosted ZoomInfo MCP (Model Context Protocol) server is how a user gets ZoomInfo's tools working in Claude Code or Claude Cowork. Nobody has to set up a developer app, though a ZoomInfo account is required. These setup conditions apply to the ZoomInfo plugin listed in the Claude plugin marketplace.